# Design note: Stable or Core for a Beta MCP extension

A Working Group with a mature Beta extension of the Model Context Protocol (MCP) has two ways forward under SEP-3392 (Extension Lifecycle, created 2026-09-25). They differ in the proposal needed and in the constraints that follow.

**Route 1: Stable**

The group, or an Extension Maintainer, files a second Extensions Track SEP, reviewed and accepted the way a Standards Track SEP is. The evidence is prescribed. The SEP MUST point to the Beta SEP and to where the extension lives, demonstrate real use with the known-implementations list, and present two independent implementations that interoperate, covering both the client side and the server side. A conformance scenario that satisfies SEP-2484's Standards Track requirements is mandatory too, unless the extension has no observable protocol behavior. At Final, the specification goes to `specification/stable/<name>` and the Extension Maintainers publish its first Stable revision.

Afterwards, new revisions need only Extension Maintainer approval, with no Core Maintainer review. Timing is the constraint: a change ships only as a new revision, published alongside or after a core protocol revision's release as Current. Until then it waits in `draft/`, visible to implementers.

**Route 2: Core**

A Standards Track SEP, reviewed like any other, promotes the feature into the core protocol. It MUST cite the extension's repository and location. The core design MAY depart from the extension, provided that the SEP defines the differences and leaves each protocol revision with one defined behavior.

**Sequencing**

Promotion may be proposed from Beta or from Stable. The group can go directly to Core, or become Stable first and propose promotion later.